Late on a volatile afternoon, a risk officer at a hedge fund wants to ask Claude what is driving risk in the book. His worry is that a chat assistant would estimate from general knowledge instead of looking at what the fund actually holds today.

The Omega Point connector for Claude is meant for this case. It lets Claude reason directly over a user's portfolio by running the same risk and performance analytics that power Omega Point's institutional dashboards. According to Omega Point, the results are "grounded in your live positions and today's market rather than the model's best guess." The figures therefore come from Omega Point's analytics applied to the fund's positions. To use it, the risk officer adds the connector from Omega Point's Claude marketplace listing and signs in with his own Omega Point credentials.